**Our tutoring bot returns Claude's thinking blocks with each request. After we summarize the early lessons, is the reasoning in the turns we kept automatically still good?**

It isn't automatic. You're describing keep-tail compaction (beta `compact-2026-09-04` on the Messages API, select models), where older turns become a summary block and recent turns follow it word for word. On a model with preserved thinking, when you send thinking blocks back, the thinking in that tail remains valid only as long as the conditions for kept thinking hold. One of those conditions restricts where you may divide the history.

Two dividing points satisfy that condition: between an assistant reply and the following `user` message, or at the end of a request you already made. Resend the kept turns exactly as stored, thinking blocks included.